Evals, in the Outtake team's view, matter for speed as well as reliability. An eval is a repeatable, graded check on an agent's run, and convention treats it as a quality gate for reliability. From building the Recon Agent, a long-running cyber investigator on Claude, Outtake concluded that the bigger payoff for long-running agents is faster development. The team's advice is to use manual "reflections" on agent runs as a roadmap to automated evals that tighten dev cycles.